**Questions and answers on the "Needs you" bucket**

The inbox-manager skill in Anthropic's Small Business plugin follows triage rules that reserve one bucket, "Needs you," for email the business owner personally has to act on.

*Which decisions count as the owner's alone?* The rules give approving a change order and accepting or declining a job as examples.

*What does "money moving" cover?* It covers an invoice over the owner's threshold, a refund request or a payment dispute.

*How does an unhappy customer show up?* The examples are a complaint, an escalation, or a second email with a sharper tone.

*What is a hard deadline?* The rules name permits, insurance renewals, tax notices and bid due dates.

*Which mail is legal or regulatory?* Contracts, lien notices, agency letters and subpoenas all fall under this signal.

*Do the owner's own promises qualify?* They do. If the owner said "I'll get you a number Wednesday" and it is Wednesday, the item belongs in "Needs you."

*What happens when payment details change?* An email with new bank or remit-to information, an urgent wire request or a lookalike sender domain goes to the owner in this bucket. It is never drafted, meaning that no reply is written for approval, and it should be verified by phone.

*How long can the list get?* The aim is five items where possible. Eight qualifying items are all listed, but twenty mean that the threshold is wrong and the triage needs tightening.